**How to list Claude Enterprise members' spend limits with the Python SDK**

This procedure prints each member's spend so far in the month next to the monthly limit that applies to them, called the effective spend limit. It uses the Spend Limits API, which requires a Claude Enterprise organization.

1. Ask your primary owner to create an Enterprise Admin API key in claude.ai. Listing is a `GET` operation, so the key needs the `read:spend_limits` scope. The `write:spend_limits` scope matters only for `POST` and `DELETE` calls.
2. Put the key in the `ANTHROPIC_API_KEY` environment variable.
3. Run the script. In the Python SDK the endpoints live in the beta namespace, under `client.beta.organization.spend_limits`.

```python
import anthropic

client = anthropic.Anthropic()

effective_limits = client.beta.organization.spend_limits.effective.list(limit=20)

for effective_limit in effective_limits:
    scope = effective_limit.scope
    if scope.type == "user":
        amount = effective_limit.amount or "unlimited"
        print(f"{scope.user_id}: {effective_limit.period_to_date_spend} of {amount}")
```

Each row has a `scope`. When its `type` is `"user"`, `scope.user_id` identifies the member. A null `amount` on an effective row means that no limit applies, so the script substitutes the word "unlimited". Monetary values are strings in minor units of the billing currency, which means cents for USD.

The argument `limit=20` does not stop the output at twenty members. It sets the page size, and the SDK requests further pages while the loop runs, so all members are printed. The `ant` CLI pages the same way.

No version header appears in the script because the SDK adds `anthropic-version` itself, as does the CLI. Someone calling the API with cURL must send that header by hand, alongside the key in `x-api-key`.